A developer whose Zoom webhooks are failing can rule out the common causes quickly before starting deep debugging. The checklist written for that job is the "Webhooks 5-Minute Preflight Runbook" (`skills/webhooks/RUNBOOK.md`), shipped with the partner-built Zoom plugin in Anthropic's knowledge-work-plugins repository on GitHub. An agent skill's standard entrypoint is `SKILL.md`, so this runbook sits beside it as a recommended operational convention and is not a file that the skill requires.